LinkedIn Hiring Pro has stated limits on what it does from Claude. The plugin helps eligible LinkedIn members draft and post one free job, but it does not create paid or promoted jobs. It does not edit or close existing jobs, and it does not manage applicants.